**Project collaboration on Claude for Work**

Claude for Work, which covers the Team and Enterprise plans, adds collaboration features to projects, the self-contained workspaces that hold chats, a knowledge base and instructions. Users on these plans can share a project with teammates. Everyone with access then benefits from the same context, the same instructions and the knowledge the project has accumulated.